An organization that wants to move its agents off the hosted Claude Managed Agents service and onto a server of its own needs access first, and access is granted by request. Someone whose Claude Console organization already has it can sign in to the Claude Console and switch to that organization. For everyone else, the request for self-hosted Claude Managed Agents goes to the Anthropic account team.